`advisor`, a key within the `multiagent` configuration of Claude Managed Agents, supplies a session with an advisor that it can consult mid-turn. In Managed Agents, an agent is a persisted, versioned configuration, and a session is a run that references it. Once the advisor is enabled, the session can consult it while a turn is still in progress. The entry takes this shape inside `multiagent`:

```
advisor: {type: "enabled", model}
```